Two friends compare notes over lunch. Dele works at a small design studio and has been browsing tools his coworkers built in Claude. Marta, a paralegal at a large firm, can't find any such page in her account and asks why.

The page Dele uses is Explore, where people find artifacts such as dashboards and calculators that coworkers share. As announced on December 9, 2026, Explore is in beta for eligible Team and Enterprise plans, and the default differs between them. On Team plans, like the studio's, it is on by default, so Dele had nothing to set up. On Enterprise plans, like Marta's firm's, it stays off until an owner turns Explore on in Organization settings. Provided her firm's plan is eligible, Marta's next step is to ask an owner of the organization to switch it on there.